Marathon training plans with daily detail for half a year are long, and a running-coach app sees them stop weeks before race day. The developer builds on Amazon Bedrock, wants Claude Sonnet 5.6, and wants a truncated plan completed in a follow-up call.

Resumable Messages cover the follow-up call. In this beta, enabled with the header `resumption-2026-10-08`, the API can pause a long turn and hand back a resumption token for continuing it. Claude Sonnet 5.6 is on the supported lists for Claude Platform on AWS and Microsoft Foundry (hosted on Azure). It is absent from the lists for Amazon Bedrock and Amazon Bedrock (bedrock-runtime). He can move to Claude Platform on AWS to keep the model, or use Claude Sonnet 5.5 on Bedrock, outside AWS GovCloud and, on bedrock-runtime, through InvokeModel only.